**Moved, renamed or unchanged: sorting the changes to Organization settings in Claude**

Anthropic's changelog entry of Dec 10, 2026 announced a new Organization settings menu for Claude's Team and Enterprise plans. The items it names fall into three kinds: those given a location in the new layout, one given a new name, and those that stay as they were.

| Item | Kind of change | In the new menu |
|---|---|---|
| Billing | Location | It sits in the new Spend section. |
| Usage | Location | It sits in the new Spend section. |
| Back to app | Location | It moves to the bottom of the menu. |
| Personal settings | Location | They are in the profile menu. |
| History | Name | It is now Billing history. |
| Settings, permissions, links | None | Anthropic says they stay the same. |

The distinction helps when older instructions need updating. A note that tells someone to open History uses a retired label, and the fix is to write Billing history. A note about Billing or Usage uses names that are still current, but it should now mention Spend, the section that holds both pages. Directions to Back to app should point to the bottom of the menu, and directions to personal settings should point to the profile menu.

The last row is a different case. By Anthropic's account, an organization's existing settings, permissions and links are the same under the new menu as they were before it.